A commercial painter has several bids out and cannot say which of them need a call this week, what each is worth, or how the customers found him.

The Deals tab covers these questions in the lightweight CRM, the simple deal-and-contact record that the crm-autopilot skill in Anthropic's Small Business plugin has Claude build for owners with no CRM. Its columns are Deal, Company, Contact, Value, Stage, Next step, Next step date, Last activity, Source and Notes. Deal is a short name the owner recognizes. Last activity is updated automatically, and Source records how the customer found the business. The skill calls Next step "the single most important column," and Next step date sits beside it.